A library's acquisitions assistant uses three kinds of tools: the ones that come with the agent, a catalogue connected over MCP, and an ordering function written in-house. The developer waits for one generic "tool finished" event after each call, and the ordering step never completes.

In Claude Managed Agents, the side that supplies a result depends on the kind of tool:

| Tool kind | Result event | Direction |
| --- | --- | --- |
| Built-in (`agent_toolset_20260401`) | `agent.tool_result` | Received |
| MCP | `agent.mcp_tool_result` | Received |
| Custom | `user.custom_tool_result` | Sent by the client |

The ordering function is a custom tool, so nothing arrives until the library's code acts. After `agent.custom_tool_use`, the client reads `evaluated_permission` to see whether to run the call, runs it, and posts `user.custom_tool_result` to `POST /v1/sessions/{id}/events`. The stream then echoes that event back. The catalogue's results need their own listener on `agent.mcp_tool_result`.